Two developers on a camping-gear shop's packing-list assistant both get a 400 from the Claude API on the same afternoon and assume that they share a bug. Both errors have the type `invalid_request_error`, but the messages differ.

The first reads "anthropic-workspace-id header must be a valid workspace ID." That request sent the header that names a workspace, but its value is malformed. The real ID is in the **ID** column of the Claude Console's Workspaces page.

The second reads "This API key is not scoped to a workspace, so this request must include the anthropic-workspace-id header with the ID of the workspace to use." That developer's API key is scoped to the organization and the header is absent. Either add `anthropic-workspace-id` or switch to a key scoped to a workspace.